Pulling one user's Claude chat histories for a particular span of time, through code, is a job for the Compliance API on the Claude Enterprise plan. The usage data that it exposes programmatically also covers activity logs and file content, and user and time range are the filters available for narrowing what comes back.